**When `http://localhost:<port>` is the wrong preview address**

A dev server that requires local HTTPS, an app served on a `*.localhost` subdomain, and an app that signs you in through a redirect can each need an address other than the default. Claude Desktop's Code tab previews `http://localhost:<port>` unless told otherwise. The setting that overrides this is `url`, added to the server's entry in the preview configuration file `.claude/launch.json`. For an HTTPS server listening on port 8443, the entry includes:

```json
"port": 8443,
"url": "https://localhost:8443"
```